Describe, agent, environment, session: these four beats make up the setup arc for Claude Managed Agents, and the Console quickstart follows the same arc.

1. Describe the task: what the agent should do and what kicks it off.
2. Configure the agent: its tools, skills, model and system prompt.
3. Configure the environment: the sandbox it runs in.
4. Start a session: one run of the agent.

Credentials are collected only at the last step.